List User Activity, in the Claude Enterprise Analytics API, had been undercounting web searches until a fix went live on November 23, 2026. Its top-level `web_search_count` did not count every search tool that Claude uses in chats. With the missing searches included, the value can be higher, and most of the additions come from Chat and Cowork unified. The fix covered data for November 17, 2026 (UTC) and later, so figures already pulled for those days can change. Earlier days were not recounted.